**Q: What does the icd10-cm-skill have Claude check before it hands over its list of diagnosis codes?**

Step 4 of the icd10-cm-skill, from the healthcare plugin in Anthropic's anthropics/healthcare repository, is a final check in which Claude walks the draft list once and tests each code three ways:

1. The note shows the condition was evaluated, managed or treated at this visit.
2. The specificity is exactly what the note documents, meaning unspecified if the note is undetailed and detailed if the detail is documented.
3. The code is the only one on the list for that diagnosis, is at full billable length and was taken from a lookup result.

A code stays only if all three hold. When two codes describe the same diagnosis, Claude is told to delete one before answering.